A copywriter at an online furniture store faces a new sofa line with dozens of fabric and size combinations, each needing its own listing text, plus a launch email.

Anthropic's Enterprise AI Transformation Guide for Retail describes a pilot for this workload: AI-powered content generation and marketing optimization. Systems generate and optimize content at scale in five forms: product descriptions for e-commerce catalogs; category landing pages optimized for SEO (search engine optimization); email marketing campaigns and subject line variations; social media posts; and product variant descriptions for every color/size combination.

The guide attaches a condition: human review occurs before publishing. Under this arrangement the system would draft the variant descriptions and the email subject line options, and the copywriter or a colleague would review them before anything appears on the site or reaches inboxes.